A project tag filter passed as nested JSON still ends up in the request URL. When the SDK or the `ant` CLI calls Claude Platform's Usage and Cost Analytics API, the object `{"claude_project": {"cost_code": ["CC-4410"]}}` becomes `tags[claude_project][cost_code][]=CC-4410`. That object goes in `tags` (CLI `--tags`). Project IDs go in `claude_project_ids` (CLI `--claude-project-id`, singular), and a grouping value such as `tags.claude_project[cost_code]` goes in `group_by` (CLI `--group-by`). Project and project tag reporting is in beta under `analytics-usage-cost-2026-08-24`.